The gateway of Claude Platform on AWS admits a public API route only if the platform's tables map that route to an AWS IAM action. A route absent from the tables is not available, and the gateway denies it. The Admin API shows the limit clearly, because just four groups of its routes are available on this platform: workspace routes, external key routes, telemetry destination routes, and Usage and Cost Analytics API routes.